**Review notes: what crosses the srt sandbox boundary on Windows**

These notes cover four channels between a Windows host and a command sandboxed by the Anthropic Sandbox Runtime (srt).

**Certificate trust.** For TLS termination (`network.tlsTerminate`), clients with their own TLS stack are handled through environment variables. Msys2 `curl`, git on its OpenSSL backend, Node and Python receive the same trust bundle as on macOS and Linux, through names including `NODE_EXTRA_CA_CERTS`, `SSL_CERT_FILE`, `CURL_CA_BUNDLE`, `GIT_SSL_CAINFO` and `CARGO_HTTP_CAINFO`. The session's `allowRead` grant gains the bundle path so that the sandbox account can open it. The experimental MXC backend (`windows.backend: 'mxc'`) refuses `network.tlsTerminate`.

The other three channels are specific to MXC.

**Environment.** The child never inherits the user's profile environment. Its variables are limited to a fixed Windows set, the proxy settings and srt's own.

**Desktop.** Sandboxed programs are able to open windows. UI stays on for all commands because turning it off makes programs that load `user32` or `gdi32`, among them PowerShell, git, node and most other tools, fail at startup with `0xC0000142`. Access to the clipboard and injection of input are still blocked.

**Loopback.** According to the srt README, loopback with a proxy is closed by measurement and not by promise. MXC 1.0 accepts a host proxy only when `ingress.default` is `allow`, and host loopback must also be allowed for one without an app identity. As measured on Windows 11 25H2 (build 26200.9711), that request let in no inbound connection from loopback or the LAN, and outbound connections to loopback ports other than the proxy's were blocked. Neither behaviour is guaranteed in MXC's documentation.